Visitors to a science museum ask a kiosk guide follow-up questions such as "tell me more about the second one", and the guide has no idea what it just listed. The Go code sends each turn through `client.Beta.Messages.New` to use the Claude API's compaction beta (`compact-2026-01-12`), but it stores only the visitor's messages. The developer plans to rebuild Claude's reply by hand with an assistant-message constructor.

The Anthropic Go SDK has no `NewBetaAssistantMessage`. The round-trip, meaning the step that puts a response back into the history for the next request, uses the response's own `ToParam()` method:

```go
resp, err := client.Beta.Messages.New(ctx, params)
if err != nil {
    log.Fatal(err)
}
params.Messages = append(params.Messages, resp.ToParam())
```

`params` is an `anthropic.BetaMessageNewParams`. The kiosk adds the visitor's next question after the appended reply and sends `params` again.